**A note to a new teammate on the async tools loop**

Welcome aboard. Our Python service uses async tools on the Claude Messages API: we answer a slow tool call at once with a `tool_result` block whose `status` is `"running"`, Claude keeps working, and we send the real outcome later. Claude calls the wait tool when it has nothing to do or say until a result arrives. Four choices in our loop may look odd, so here are the reasons.

We call the Messages API directly and skip the SDK's tool runner. The runner has no support for async tools. When Claude calls `wait`, the runner answers with its unknown-tool error, such as `Error: Tool 'wait' not found`. A tool function can't return a running result either.

We also avoid this familiar condition:

```python
while stop_reason == "tool_use":
    ...
```

Claude may tell the user something and end its turn while one of our calls is still running. That condition would exit there, and so would a test for `end_turn`. Our loop checks whether any call is still running, waits for its result, and sends the result in a new `user` message.

The client has `max_retries=10`. The SDK default is 2, and with so few retries a short API overload can end the loop within seconds. The loop's `finally` block would then stop jobs that are still in progress.

Finally, we stay on the latest SDK version, which is where the types for `status` and for the wait tool are. If your environment lacks those types, the installed SDK is behind. A coding assistant that finds them missing should ask you before it upgrades the package.